**Opening one run of an agent**

After his agent finished reconciling a month of invoices, Tomasz, a freelance bookkeeper, wanted to open that particular run in the browser and review it.

The run is a session in Claude Managed Agents (CMA), and the CMA API reference of the launch-your-agent Claude Code skill gives the Console link for one:

```
…/workspaces/<workspace>/sessions/<SESSION_ID>
```

It follows the same pattern as the skill's other Console links, which start with `https://platform.claude.com/workspaces/`. Tomasz puts in his workspace and the session's ID.

The reference attaches two conditions. The link should be confirmed on first click, unlike the agent link, which is marked as confirmed in use. And if the session link returns a 404, the fallback is the sessions list in the Console, where Tomasz can look for the run instead.